`MobileRTCMeetingServiceDelegate` is the delegate that a class implements to receive AI Companion events in the Zoom Meeting SDK for iOS. The partner-built Zoom plugin for Claude shows two methods on such a class. `onAICompanionActiveChanged(_ isActive: Bool)` receives whether AI Companion is active, and `onAICompanionFeaturesChanged()` is used to refresh the available features.

```swift
class MeetingDelegate: NSObject, MobileRTCMeetingServiceDelegate {
    func onAICompanionActiveChanged(_ isActive: Bool) {
        print("AI Companion active: \(isActive)")
    }
    
    func onAICompanionFeaturesChanged() {
        // Refresh available features
    }
}
```